Agents at a real estate brokerage use an assistant that can send many helpers through neighborhood sales files at once. Its developer wants that to happen when someone asks for it, or throughout a session flagged for deep analysis, and at no other time.

Anthropic's orchestration mode example for the Claude API (Python SDK, `claude-opus-5-6`) writes this rule into the description of its `Workflow` tool, which runs subtasks as parallel agents:

```python
"Opt-in: only use this tool when the user explicitly asks for a workflow, or when a "
"system message confirms that orchestration mode is on.\n\n"
```

The second trigger is lasting. A mid-conversation system message, placed among the turns while the top-level `system` field stays unchanged, makes the permission standing until another system message says the mode is off. The opt-in rule then applies again. Only certain models and platforms support mid-conversation system messages, and fan-out multiplies token usage.